**Briefing for lab heads and postdocs: the scientific-problem-selection skill**

**Subject.** The scientific-problem-selection skill is included in the Bio-Research plugin in Anthropic's knowledge-work-plugins GitHub repository. It guides scientists through nine component skills for choosing and managing research problems.

**Premise.** The skill's central insight is "Problem Choice >> Execution Quality". By its account, good execution of an important problem yields substantial impact, while even brilliant execution yields only incremental impact if the problem is mediocre.

**Use by principal investigators.** The skill lists four occasions for PIs: a new lab, a new direction, mentoring trainees and grant cycles. It directs them to Skill 1 (ideation), Skill 3 (impact), Skill 4 (parameters) and Skill 6 (adversity), on an ongoing basis that becomes part of lab culture.

**On parameters.** Skill 4 decides what to fix in a project and what to keep flexible. The related concept is the "Parameter Paradox": a project turns brittle when too many parameters are fixed and becomes paralyzed when too few are. The sweet spot is to fix ONE meaningful constraint.

**On adversity.** Skill 6 prepares for crises as opportunities. According to the "Adversity Principle", crises are inevitable, so researchers should not be surprised by them, and they are opportune, so researchers should not waste them. The stated strategy is to upgrade the project at the same time as fixing the problem.

**Use by postdocs.** The advice for postdocs is to cover all nine skills in 1-2 weeks of intensive planning, emphasizing independence and risk management. The listed occasions are starting a new position, planning independent projects and fellowship applications.